Mei runs the dashboard at an online language school, and its record for one class is out of date because a notification from Zoom never arrived. She needs a way to repair such records.

In the Zoom plugin's distributed meeting fallback reference (`anthropics/knowledge-work-plugins`), the fallback for missed webhook events is the poller `reconcileMeetingState(meetingId, hostUserId, deps)`. It asks Zoom directly, fetching `https://api.zoom.us/v2/meetings/{meetingId}` with a bearer token from the token broker, the central service that hands out access tokens. If the response is not OK, it returns and changes nothing.

Otherwise it merges the answer over the projected state, which is the record built from earlier events:

```ts
const merged = {
  ...projected,
  status: apiState.status || projected.status,
  topic: apiState.topic || projected.topic,
  hostId: hostUserId,
  reconciledAt: Date.now(),
};
await deps.stateStore.put(meetingId, merged);
```

The API's `status` and `topic` win when present, and the projected values remain when the API has none. The poller sets `hostId` and `reconciledAt`, then writes the result to the state store.